**Matching example values to user profile fields**

In the sample profile that the Claude API reference gives for the beta Get User Profile endpoint, the string `"unrestricted"` belongs to `enforcement_status`, and the empty array `[]` beside it belongs to `enforcement_actions`. The value `"application"` appears under `access_type`, and `"user_profile"` appears under `type`. A timestamp written as `"2026-03-15T10:00:00Z"` fills two fields, `created_at` and `updated_at`. These are the values of one example `BetaUserProfile`, the record of an entity that a platform serves.